**Two fields, one deleted store ID**

The ID of a deleted memory store appears twice in the Claude API's response to the beta request `DELETE /v1/memory_stores/{memory_store_id}`. Only one of the two fields is the recommended place to read it, and that is `memory_store_id`. The other field in the `BetaManagedAgentsDeletedMemoryStore` object, `id`, holds the same `memstore_...` identifier but is deprecated.